The "correct trace" is the idea Ramp uses to study its agents, as CTO Rahul Sengottuvelu described it on Office Hours with Boris Cherny. A trace is the record of what an agent did, and the correct one answers what command the model should have run in a given scenario. Ramp then asks why the model did not get there: perhaps a context issue, perhaps no access to the right tool. Sengottuvelu said Ramp has tried to focus more on individual traces than on aggregate benchmarks, while granting that benchmarks give a lot of information across models.